A language tutoring app sends fast mode requests (`speed: "fast"`) to Claude Opus 5.5 and lists Claude Opus 4.8 as a backup model. Normal traffic looks healthy, so the developer assumes that the late-November model changes missed the app.

The backup path still needs a look. Fast mode was removed for Claude Opus 4.8 on November 30, 2026, and requests to `claude-opus-4-8` with `speed: "fast"` now return an error. When fast mode requests are able to fall back to that model, the thing to inspect is the model's fallback entry and its `speed` setting.

This applies to both ways of falling back: server-side fallback and the SDK middleware. The "Fallback with fast mode" documentation gives the `speed` setting for each, so the developer should identify which mechanism the app uses and follow that case.